**Reviewer's Checklist for a funding-digest Slide**

This checklist compares a finished slide with Step 7 of the funding-digest skill, which ships in S&P Global's partner-built plugin in the anthropics/financial-services repository.

- **Preparation and format.** Step 7 has Claude read `/mnt/skills/public/pptx/SKILL.md` and `/mnt/skills/public/pptx/pptxgenjs.md` before starting, then produce exactly one slide with `pptxgenjs`. The result should be dense with information yet clean, an "executive dashboard" and not a "wall of text."
- **Order of sections.** Reading downward, confirm the "DEAL FLOW DIGEST" header with period, sectors and date, then four stat cards in a row, then Key Takeaways with company logos, then the Top Deals table, and finally a footer containing the source line and the AI disclaimer.
- **Type sizes.** The title should measure 28–32pt in bold white on the near-black header bar. Stat numbers are 36–44pt bold, and their labels are 10–12pt medium gray. Takeaways run 12–14pt and align left. Table text falls between 9 and 11pt, links are 9–10pt muted blue, and the footer is 8pt medium gray.
- **Table styling.** Look for white header text on a near-black `1A1A1A` row, with body rows alternating between `F5F5F5` and `FFFFFF`. No cell may have a colored fill. A down round, meaning one priced below the prior valuation, may show a small red "(↓ down)" text tag beside its amount.
- **Table position.** A table pushed against the left edge of the slide fails the check, because it must be centered horizontally. The `x` value given to `slide.addTable` comes from `x = (slideWidth - tableWidth) / 2`. With the skill's 16:9 width of 13.33", expect 0.67 for a 12" table and about 0.42" for a 12.5" table. If the column widths in `colW` were edited, `TABLE_X` should equal `(SLIDE_W - sum(colW)) / 2`.